**Q: I saw something called "athenahealth" in the Claude marketplace. What does it actually connect Claude to?**

It connects Claude to your own athenahealth medical record. The athenahealth listing on the Claude marketplace, which is labeled beta, makes that link through a connector named the athenaPatient MCP connector. The listing sums itself up as "Your athenahealth records, securely connected to Claude," and its stated purpose is to help you better understand your health information. So athenahealth is the name you'll see on the marketplace listing, while athenaPatient is the name of the MCP connector that gives Claude access to the record.